Ingrid, who monitors outbound traffic, counts dozens of model calls from one Claude Code session but far fewer approval requests to Anthropic. She expected a one-to-one match and wonders whether some went missing.

The self-hosted Agent Proxy treats Anthropic API connections differently from other requests. A check is the description the proxy sends Anthropic before forwarding traffic. For API connections, one check can cover a session's connections, and that check doesn't include headers.

Ingrid may also see token redemption calls, in which the proxy exchanges a runner's or session's token for an Anthropic token. To redeem a token, the proxy can also send the request's unredacted path, without its query string. When a runner registers, these calls carry the secret the runner starts with to Anthropic to check it: the environment secret or, for an on-demand runner, a single-use secret.